`role` determines how to read `created_at` on a message from Get chat messages, the Claude Compliance API endpoint for Claude Enterprise chat content:

| `role` | What `created_at` records |
|---|---|
| `user` | When the message was sent |
| `assistant` | When Claude finished generating the message |

An assistant timestamp therefore marks completion of the reply and not its start. The `chat_messages` array is sorted by this same field.